**Three values sized for an older model**

An output cap, a threshold that starts compaction and a spending forecast all rest on an assumption about how many tokens a piece of text takes. If they were chosen for Claude Opus 4.6, 4.5 or 4.1, that assumption may be low for Claude Opus 5.6, whose tokenizer can count more tokens for identical text. Give extra room to cost estimates, to compaction triggers and to the Messages API field `max_tokens`, spelled `maxTokens` in Java and PHP and `MaxTokens` in C# and Go. Where your own code approximates token numbers, verify its results with token counting.